# Lab exercise: a library lookup tool for Claude, written in Rust

**Goal.** Use the Anthropic Rust SDK (beta, Rust 1.94.1 or later) to let `Model::ClaudeOpus5_6` call a book lookup function. A tool is a function that Claude can ask your program to run.

**Step 1: dependencies.** Besides the Tokio runtime, run this command. It enables the `schemars` feature of the `anthropic` crate and the `derive` feature of `serde`.

```bash
cargo add anthropic schemars serde --features anthropic/schemars,serde/derive
```

**Step 2: describe the input as a struct.** No JSON schema is written by hand. The `schemars` crate produces it from the type and its doc comments.

```rust
#[derive(serde::Deserialize, schemars::JsonSchema)]
struct FindBook {
    /// The title to search for
    title: String,
}
```

**Step 3: register the tool and answer its calls.**

```rust
let tool = Tool::for_type::<FindBook>("find_book").description("Find a book on the shelves");
let mut params = MessageCreateParams::builder()
    .model(Model::ClaudeOpus5_6)
    .max_tokens(1024)
    .add_tool(tool)
    .messages([MessageParam::user("Where is Moby-Dick?")])
    .build();
let mut reply = client.messages().create(&params).await?;

while reply.stop_reason == Some(StopReason::ToolUse) {
    let results = reply
        .tool_uses()
        .map(|call| {
            let FindBook { title } = call.parse_input()?;
            Ok(call.result(format!("{title} is on shelf 4")))
        })
        .collect::<anthropic::Result<Vec<_>>>()?;
    params = params
        .add_message(reply)
        .add_message(MessageParam::user(results));
    reply = client.messages().create(&params).await?;
}
println!("{}", reply.text());
```

**Check your understanding.**

1. *What keeps the loop running?* A stop reason of `StopReason::ToolUse`. Any other value ends it.
2. *How does a call's input become a `FindBook`?* `tool_uses()` yields each call, and `parse_input()` returns its input as the Rust type.
3. *Which two messages are added per round?* Claude's reply comes first, followed by a user message holding the values built with `call.result(...)`.
4. *Which method attaches the tool to the request?* The params builder's `add_tool()`.